**`redacted_at` on a memory version**

`redacted_at` is the field to check when you need to know whether a memory version (one recorded change to a memory) in the Claude API's beta memory stores was redacted. Redaction does not make the retrieve request fail. The Retrieve a Memory Version call succeeds, and four fields come back as `null`: `content`, `path`, `content_size_bytes`, and `content_sha256`.